# Worked example: adding Enterprise Frontier Safeguards alongside Legacy ZDR

A company has a Business Associate Agreement (BAA) with Anthropic and Legacy Zero Data Retention (ZDR). It wants Enterprise Frontier Safeguards (EFS), in beta on Claude Platform, for some internal traffic that contains no protected health information (PHI).

**Choosing the organization.** Because the company has Legacy ZDR, EFS has to run in a new organization. The team contacts its Anthropic account team about that organization first and accepts the terms only afterward.

**Placing PHI workloads.** The company finds that its BAA coverage relies on Legacy ZDR, so PHI work runs in the Legacy ZDR workspace, in an organization without the no-PHI record. Had the coverage not depended on Legacy ZDR, that work would have gone to a separate organization with HIPAA readiness turned on.

**Protecting the current organization.** The no-PHI record is what Anthropic keeps when a company confirms in the Verification Portal (portal.anthropic.com) that an organization doesn't process PHI, and creating or linking an organization there usually includes the confirmation. The current organization might already hold PHI. The team therefore avoids answering **No** to its PHI question, avoids linking it from another organization, and never requests the record for it.

**Getting access.** Access turns on the Compliance API for the new organization, while no workspace has EFS yet. Reversing access later would take a request to the account team.

**Splitting traffic.** EFS covers all requests to all models in a workspace where it is on, and the Default Workspace isn't eligible. The team puts the EFS traffic in a workspace of its own and keeps the remaining traffic in other workspaces.